**Q: Claude ran an installer through the bash tool that stopped to ask a yes/no question, and every later command froze too. Why would one prompt take down the whole session?**

The cause is how a persistent session detects the end of a command. With the Claude API bash tool (`bash_20250124`), your application keeps one bash process alive and prints a unique marker line, called a sentinel, after each command. A command waiting for input never finishes, so its sentinel never arrives and the session stays blocked forever.

Put a deadline on every command. Once it passes, stop the shell along with everything the command started, then restart the session. The bash tool can't run commands that wait for input on stdin, and a deadline is what gets you out when one slips through.